**The formatter that never runs**

Diego added a few lines to his settings file so that his code gets formatted each time Claude Code edits a file. After a dozen edits, nothing has been formatted and he can't tell whether Claude Code knows about his command.

What he configured is a hook, a user-defined shell command that Claude Code runs at a specific event in its lifecycle. When a configured hook never executes, the built-in hooks browser shows what is registered. Diego types this at the Claude Code prompt:

```text
/hooks
```

He then confirms that the hook appears and that it sits under the correct event, which is `PostToolUse` for a command that should run after an edit.

The check differs for a hook defined in managed settings. In that case, he would confirm that the policy is in force instead of looking in `/hooks`.